Somewhere around its summarizing step, a freight-quote agent loses the reasoning in its recent turns, and reading request logs by eye has not revealed where.

For on-demand compaction on the Claude API (beta `compact-2026-09-04`), the `prefix_diff.py` script for preserved-thinking migration compares captured requests. Because the front of the history is replaced by a `compaction` block, it lines a request up with the earlier one using a kept thinking block present in both.

Capturing the compaction request itself unlocks three more checks:

- its `system` and `tools` against the conversation's;
- the `system` and `tools` of the adopting request (the first to carry the block) against the compaction request's;
- whether the dropped range equals the messages that the compaction request carried.

The agent should log that call along with ordinary turns. It should also send the block as its own `assistant` message, the only form in which the script checks kept turns.